**Two setup statuses that can trace back to an outbound proxy**

Outbound traffic that goes through a forward proxy can lose a header that MCP tunnel setup in Claude Enterprise needs. The result can be a 401, where the proxy deserves a look before anything else. It can also be a 404 whose text isn't `Tunnel not found`, where you should also confirm that you use images that passed release verification. The header in both cases is `anthropic-beta`, and the remedy is making the proxy forward it.